A consultant, Graham, travels most weeks and wants to hear from someone who actually moved a job from laptop to phone mid-trip. Anthropic's July 7, 2026 announcement of Claude Cowork on mobile and web included such an account from Armmand Hosseini, who works in Customer Success at Ramp. Cowork is the product where a user hands Claude a task to carry out. Hosseini said: "I built a dashboard to track my clients while traveling. I started on my laptop and picked the session up on my phone while waiting for my bag to come out. It just held the thread." This is one customer's report, and it illustrates Anthropic's claim that Cowork sessions and files follow the user across devices.